**Our chats start as plain conversation and tools only matter later, if at all. Can I begin with nothing but deferred tools?**

That setup is risky, because the Claude API can answer with a 400 when every entry in `tools` carries `defer_loading: true`. If there is any chance the conversation will use tools, include at least one non-deferred tool in the very first request. Adding it later is not a way out on models with preserved thinking, such as Claude Haiku 5.5 or Claude Fable 5.2: their `thinking` blocks are checked against the tool set that produced them, and a regular tool must never be appended mid-conversation. The tools that aren't ready yet can still be deferred.